# Recipe: a test token for each protected MCP server

**Makes:** one Claude Messages API request that reaches two OAuth-protected servers through the MCP connector (beta), which connects to remote Model Context Protocol servers directly from the API.

**You need:** Node.js and both server URLs.

**Timing:** the OAuth flow must be finished before you call the API. Refreshing the token later, as needed, is also your job.

**Get a token.** The MCP inspector walks you through obtaining an access token for testing. Do this once for each server:

1. Start it with `npx @modelcontextprotocol/inspector`.
2. Under **Transport type** in the left sidebar, pick **SSE** or **Streamable HTTP**.
3. Type in the server's URL.
4. On the right, after **Need to configure authentication?**, click **Open Auth Settings**.
5. Click **Quick OAuth Flow** and approve on the OAuth screen.
6. Work through **OAuth Flow Progress**, clicking **Continue**, until **Authentication complete** appears.
7. Copy `access_token`.

**Assemble.** Paste each value into the `authorization_token` field of the matching server definition. List both definitions in `mcp_servers`, then add one MCPToolset (an `mcp_toolset` entry) for each server to `tools`:

```json
{
  "model": "claude-opus-5-6",
  "max_tokens": 1000,
  "messages": [{"role": "user", "content": "Use tools from both servers."}],
  "mcp_servers": [
    {"type": "url", "url": "https://mcp.example1.com/sse",
     "name": "mcp-server-1", "authorization_token": "TOKEN1"},
    {"type": "url", "url": "https://mcp.example2.com/sse",
     "name": "mcp-server-2", "authorization_token": "TOKEN2"}
  ],
  "tools": [
    {"type": "mcp_toolset", "mcp_server_name": "mcp-server-1"},
    {"type": "mcp_toolset", "mcp_server_name": "mcp-server-2"}
  ]
}
```

**Serve.** Send the body with a single MCP beta header that your platform accepts, such as `mcp-client-2026-11-21`, in the `anthropic-beta` HTTP header.